When a user asks for a UGC (user-generated-content style) video and gives no quoted speech, Claude is told to draft a script and place it in the plan summary, where the user can read and correct it during the generation window. The reason given is that UGC with no script is a guaranteed regression. Compressing the script is one of three shortcuts the QuickDesign skill in anthropics/claude-plugins-community forbids even in Claude Code's auto mode. The others are surfacing the plan once the bash call is under way and dropping the plan because "the brief was clear enough".